While trying out a new plugin, developer Elena wants to test its chart-drawing skill with `claude -p`. A skill is a folder with a `SKILL.md` instruction file, and hers tells Claude to run a Python script.

In Claude Code, running a skill's script is a Bash tool call, so it needs the user's permission. Because `claude -p` can't stop to ask, Elena has to allow the script on the command line. She adds `--allowedTools` with a rule that uses the script's absolute path:

```bash
--allowedTools "Bash(python3 /path/to/my-plugin/skills/render-chart/scripts/render.py *)"
```

She replaces `/path/to/` with the plugin's real location on her machine. The absolute path matters because Claude runs the script by that path and `Bash()` rules match the whole command line. A wildcard placed before the path would approve more than she intends.